Matching the 91% of prompt tokens that an unchanged session read from the cache was possible at only one of three moments tested. A Claude Sonnet 5 triage agent, measured by Anthropic in August 2026 with the 5-minute cache, moved from low to default effort and gained one tool. Doing that mid-session gave 85%. Doing it on the request that set off the conversation's summarization gave 86%. The timing that held 91% was the first request after compaction had finished summarizing.